**Q: Reviewing a teammate's pull request that is supposed to make a Claude Managed Agents session use async tools. What should I see in the request?**

A: Check two things. The request that creates the session should set `async_tools` like this:

```json
{
  "async_tools": {"type": "enabled"}
}
```

That snippet shows only the relevant field of the session creation body. The request also has to carry the beta header `managed-agents-2026-04-01`, because async tools are a beta feature, available on select models.

Pay attention to where the field is set. Async tools, which let the agent keep working and answer messages while its tool calls run, are turned on for one session at the moment you create it. If the code creates sessions in several places, each place that needs the behavior has to set the field.